**We run Claude for Word through Amazon Bedrock rather than Claude Enterprise. Does session reconstruction from the OTEL collector work differently for us?**

Only the first step changes. In a direct-provider deployment of Claude for M365 (Amazon Bedrock, Google Cloud Vertex AI, Microsoft Foundry, or an LLM gateway), filter the `agent.query` spans, one root span per user turn, by `session.id` to isolate a single session. Use `document.url` to tell which file it concerned.

From there, rebuild each turn exactly as a Claude Enterprise organization would: follow the `agent.query` span's trace ID to its `agent.tool_execution` spans and order them by timestamp. If your users sign in with neither a Claude account nor a Claude for Government sign-in, the spans won't tell you who the user was.